**Who follows the cap rules on the customer's side of Linked billing**

The person who links an organization to a Linked billing app, plus that customer's Admin and Billing members in the Claude Console, are all subject to the same rules on one setting: the ceiling on what the app may bill the customer in a month. In the Claude Platform OAuth beta this ceiling is the spend cap, shown on the approval page under the name monthly spend limit.